**Keeping a culinary tutor on the school's own sites**

A cooking school wants its tutor to read only the school's recipe and technique sites. The developer currently checks each link in application code, and plans to rebuild the tutor on Claude Managed Agents.

Claude's web fetch tool has two domain filters: `allowed_domains` (fetch only from these) and `blocked_domains` (never fetch from these). A single tool definition cannot combine them, and an approved list fits this case. In the Messages API:

```json
{
  "type": "web_fetch_20250910",
  "name": "web_fetch",
  "allowed_domains": ["example.com", "docs.example.com"]
}
```

On Claude Managed Agents, web fetch is on by default in the agent toolset, and these domain fields are set on the toolset's `web_fetch` entry. That entry also accepts `max_content_tokens`, the approximate cap on fetched text.